Scrolling through a JSON response late in the afternoon, a junior developer at an insurance broker is trying to find where an uploaded document's marking is recorded. Her team lead told her that the information is available for files uploaded to Claude but did not say what the key is called.

In Compliance API JSON, the field is `purview_sensitivity_labels`. It holds the ID of the Microsoft Purview sensitivity label, the marking such as Confidential that comes from the uploaded file itself. Searching the response for that field name takes her to the label ID.

The field belongs to a beta that Anthropic announced on Dec 9, 2026 for eligible Claude Enterprise organizations. The beta covers Word, Excel, PowerPoint, and PDF files that members upload to a chat or project.